**Creating a changelog writer from a Python script**

A developer of a mobile fitness app wants a Python script that sets up an agent to turn repository files into release changelogs. Fetching pages by address has no part in the job, so she wants that ability left out from the start.

In the Python SDK, an agent for Claude Managed Agents (beta) is created with `client.beta.agents.create`, and its tools are passed in the same call:

```python
agent = client.beta.agents.create(
    name="Changelog Writer",
    model="claude-opus-5-6",
    tools=[
        {
            "type": "agent_toolset_20260401",
            "configs": [
                {"name": "web_fetch", "enabled": False},
            ],
        },
    ],
)
```

The `agent_toolset_20260401` entry enables the built-in toolset, and the single `configs` item disables `web_fetch`. Every other tool keeps its default of enabled, including `web_search`, which is a separate tool. On Amazon Bedrock, neither web tool is available.